A team ships a warehouse dispatch assistant in two deployments, one on the Claude API and one on Vertex. They want tools to appear and disappear during a conversation without losing the prompt cache, and they need to know what to switch on in each deployment.

Mid-conversation tool changes, a beta feature, are enabled with one of two beta headers. The header `inline-tools-2026-09-15` accepts tools by value, meaning a full definition inside the block, or by reference, meaning the name of a tool already declared in `tools[]`. The header `mid-conversation-tool-changes-2026-07-01` works by reference only.

On Bedrock Mantle and Vertex, `mid-conversation-tool-changes-2026-07-01` is the only one available. The Vertex deployment must therefore send that header and declare up front every tool it may add. The Claude API deployment can use `inline-tools-2026-09-15`. Both need a supported model, such as Claude Opus 5.